**Checklist before an unattended Claude Managed Agents run**

Go through these checks when a script creates an agent over raw HTTP (cURL) and nobody will be watching its session.

**1. The request is addressed correctly.** Creating the agent is a `POST` to `https://api.anthropic.com/v1/agents`. Four headers accompany it, the last being the beta header for Managed Agents:

```bash
HEADERS=(
  -H "Content-Type: application/json"
  -H "x-api-key: $ANTHROPIC_API_KEY"
  -H "anthropic-version: 2026-10-21"
  -H "anthropic-beta: managed-agents-2026-04-01"
)
```

**2. The toolset defaults are stated.** The `agent_toolset_20260401` entry in `tools` configures the agent toolset. Its `default_config` object holds the toolset-wide settings and accepts `enabled` and `permission_policy` side by side:

```json
"default_config": { "enabled": true, "permission_policy": { "type": "auto" } }
```

**3. The policy has the right shape.** `permission_policy` is an object, and the word `auto` is the value of its `type` field.

**4. Paused calls have a planned answer.** Under `auto`, a tool call can stop and wait for approval. With no person present, the answer to give is `deny`. Never write logic that replies `allow` to every paused call.

**5. Both web tools were considered.** `web_fetch` and `web_search` are distinct tools, so the `configs` array of per-tool exceptions needs one item for each:

```json
"configs": [
  { "name": "web_fetch", "enabled": false },
  { "name": "web_search", "enabled": false }
]
```

**6. Any web access is justified by the job.** Change either item to `"enabled": true` only if the job as described needs the web. For a general-purpose or open-ended job, both stay off.